After a developer on a code-review bot decided to control thread usage, every non-blocking call that receives Claude's comments piece by piece gained the same extra thread-pool argument. New call sites keep forgetting it.

The Anthropic Java SDK can set that pool once for the whole client. The builder method `streamHandlerExecutor` chooses the executor on which async stream handlers run:

```java
import com.anthropic.client.AnthropicClient;
import com.anthropic.client.okhttp.AnthropicOkHttpClient;
import java.util.concurrent.Executors;

AnthropicClient client = AnthropicOkHttpClient.builder()
    .fromEnv()
    .streamHandlerExecutor(Executors.newFixedThreadPool(4))
    .build();
```

One mistake needs avoiding. The builder also has `completionExecutor`, which sets the executor that starts async requests and processes their responses. Never give both methods the same bounded executor. An async stream occupies a `streamHandlerExecutor` thread until the stream ends, so a handful of streams could claim every thread in a shared pool and delay all other async calls.